**Offering patience only when the oven schedule is slow**

A wholesale bakery's production assistant answers most questions at once, and only occasionally starts a slow scheduling run across all ovens. The developer's idea is to give Claude the ability to pause only in the turn where that run begins.

That ability is the wait tool, which Claude calls to wait for an async tool call on the Claude Messages API. It should be declared on the first request of the conversation, even if many turns pass before it is used.

A late addition has two costs. The wait tool's entry changes `tools`, which invalidates the prompt cache. With preserved thinking, adding the entry or editing it can also fail the prefix check on the earlier conversation, and the outcome of a failed check depends on the model. The bakery app includes the entry from the first request and leaves it unchanged afterward.